Removing a retake, trimming an intro, or cutting a section identified by the words spoken in it are edits a user can ask Claude to make on a video. These requests fall under transcript-based editing, where the spoken content serves as the way to point at footage. The feature comes from Descript, the video and podcast editor available as a plugin in the Claude marketplace.